**Worked example: one response, two tool calls, one of them async**

A coding agent on the Claude API has two custom tools: `read_file`, which returns immediately, and `run_tests`, which takes minutes. Claude can call several tools in one response, which is known as parallel tool use. With async tools, some of those calls can be async: the application answers them at once and delivers their outcome later. This requires a model that supports async tools and a tool loop written by the application.

Suppose Claude's response contains a `run_tests` call (`toolu_01`) and a `read_file` call (`toolu_03`). The application answers both in the same user message:

```json
{
  "role": "user",
  "content": [
    {
      "type": "tool_result",
      "tool_use_id": "toolu_01",
      "content": "Started job 12. The tests are still running.",
      "status": "running"
    },
    {
      "type": "tool_result",
      "tool_use_id": "toolu_03",
      "content": "def login(user): ..."
    }
  ]
}
```

The first block is a running result. Its `status` of `running` makes the `run_tests` call async, so that call accepts more results, and its `content` says that the work is still going on. The second block has no `status`. A first result without `status` is final whatever its text says, so the `read_file` call has ended and takes no late results.

Because `messages` now contains a running result, the request must list the wait tool, which lets Claude wait for the outcome:

```json
{ "type": "wait_20261101", "name": "wait", "max_wait_seconds": 600 }
```

That entry belongs in `tools` from the first request of the conversation, since adding it later changes `tools` and affects prompt caching and preserved thinking. If Claude then calls `wait`, the application leaves that call unanswered until the tests finish or the wait limit is reached. When the tests finish, it sends a result for `wait` together with a late result for `toolu_01`.